Multi-cloud backup, recovery, inventory, and onboarding are the four areas served by one MCP server in the Claude marketplace. It makes a set of AI agent tools and skills for those jobs available as a plugin. The tools and skills come from Eon, the plugin carries the name Eon, and its listing sits at claude.com/marketplace/plugins/eon.